Two subsidiaries of a publishing group use the same fact-checking assistant, each with its own Claude API organization. An engineer at one receives recorded conversations from the other and replays them with her own key, hoping to learn why reasoning disappears between turns. The `thinking` blocks are dropped and no cause is given.

This result is a side effect of the replay. Under Claude's preserved thinking, a capture from another organization still gets its blocks dropped, but the drop is not diagnosed, and it teaches nothing about the harness, meaning the code that builds and resends the history.

She has two sound options. She can replay with a key from the organization that produced the capture, or she can record new conversations under her own organization and replay those with her key.